The Zoom Cobrowse SDK version is chosen with semantic versioning at the end of the CDN URL. Writing `js/2.13.2` fixes the exact version 2.13.2. Writing `js/2.13.x` picks up the latest patch, meaning a version `>=2.13.0 and <2.14.0`. The get-started guide in the Zoom plugin for Claude gave 2.13.2 as the current version as of February 2026.